The hardest strategy and data problems went to Claude Fable 5.1, and most day-to-day tasks went to Claude Opus 5.5. That split between two models supported a food bank's sourcing of food, scheduling of its fleet, stewardship of donors and strategic planning. It is the arrangement that a Claude customer case study describes at Montgomery County Food Bank in Texas.